**Where do I see usage-credits spend in Claude Code on a Team plan?**

*I'm a member of a Team workspace and remember `/usage` not showing any credits spend for me. Is there another place to look?*

Look at `/usage` again. Claude Code 2.1.236 (August 19, 2026) changed that command so the usage-credits spend row appears for Team and Enterprise members. The same update also made a capped row show up at 0% before anything has been spent, so you can see it even when your spend is still zero. If the row is missing, check your version with `claude --version` to see whether you have 2.1.236 or newer.